# Decision guide: which theme feature does a Claude Code mod need?

A Claude Code mod, a plugin that customizes the interface, sets its theme for the Claude Desktop app's Code tab with `$.theme.set`. Match the goal to the feature.

**Bubble colors that change with light and dark mode.** Use message colors. Add `bg-user-message`, `text-user-message`, `bg-assistant-message` or `text-assistant-message` to `inputs.light` and `inputs.dark` of the theme that `makeColors` returns. Leave `color` and `backgroundColor` off the matching `UserMessage` or `AssistantMessage` in `style`, since those win.

**Colored text in a theme with a backdrop.** Use `style`, which needs Claude Code v2.1.329 or later, and pair each text color with a solid `backgroundColor`. A text color over a backdrop shows only when its background is solid or nearly so. That applies to `UserMessage`, `AssistantMessage` and `ToolUse`, including when `Text` or `Heading` supplies the color.

**Background audio or short event sounds.** Pass `sound`, also on v2.1.329 or later. Users of the terminal, the VS Code extension or the mobile app hear no theme sound.

**A recorded clip.** Theme sound takes no audio file. Express the idea as layers of tones and noise, which the Desktop app turns into audio, and consult `ThemeSound` in the types for your build for the waves, fields and ranges.

**Steady or occasional sound.** Give a layer `drone: true` for unbroken playback, as in `{ wave: 'brown', drone: true, gain: 0.2 }`, or `scatter` to play now and then. Loudness is `gain`, between 0 and 1.

**A faster or slower melody.** Change `step`, the gap in seconds between notes. In `{ wave: 'bell', notes: ['C5', 'E5', 'G5'], step: 0.15, gain: 0.3 }` it is 0.15 seconds.